A shared issuer is an identity token issuer that serves many customers, such as the one run by a hosted CI service. Every Claude API federation rule on such an issuer must name your own organization, project, or repository on that platform. Without that, the rule would accept tokens from all of the issuer's customers. The API rejects unpinned rules on certain shared issuers, including GitHub Actions and GitLab.com, but you shouldn't rely on that check for others.